**Q: I've been a product manager for years and already have my spec writing sorted. Leeward Product Management Toolkit goes beyond PRDs into things like pricing and competitor work, right?**

Yes. According to its listing in the Claude marketplace on claude.com, the Leeward Product Management Toolkit plugin covers ten areas, and PRDs (product requirements documents) are only one of them. Pricing and competitive analysis are both named, alongside market research, strategy and launch planning. The listing also includes sprint planning, OKRs (objectives and key results), stakeholder updates and adversarial review. The plugin addresses these areas through product management skills, commands and agents, which the listing says are meant for the whole job.